**Q: I'm new to Microsoft Ads and not sure my sales are being counted properly. What does Microsoft Ads Optimizer check on the tracking side?**

Tracking is handled by the microsoft-ads-conversion-qa skill. Microsoft Ads Optimizer is a Claude marketplace plugin made by Automations.app, and its listing says this skill audits five areas of a Microsoft Ads setup: Universal Event Tracking (UET), conversion goals, Microsoft Click ID (MSCLKID), CAPI and offline conversion readiness. The skill performs an audit and is one of the plugin's 11 read-only agent skills.